The release freeze at Hiroshi's publishing company pins the Python Agent SDK to version 0.2.120 until next quarter. His manuscript tool returns whole chapters, and he wants Claude Code to keep that text in the conversation instead of saving it to a file. He assumes that he has to wait for the upgrade.

He can do it now. The setting is `maxResultSizeChars` on `ToolAnnotations`, the class of behavioral hints passed to `tool()`. It became a typed field in Python Agent SDK 0.2.140, but versions 0.1.55 through 0.2.139 still let him pass it as a keyword argument:

```python
from claude_agent_sdk import ToolAnnotations

hints = ToolAnnotations(readOnlyHint=True, maxResultSizeChars=200000)
```

The value is a character count of up to 500,000, and results containing images aren't affected. On his version he keeps the camelCase `readOnlyHint`, because snake_case hint names also require 0.2.140 or later.